The meeting-follow-up skill in the Endgame plugin for Claude generates source-backed follow-up once a meeting has ended. It applies to customer, prospect, renewal, implementation, partner and internal account meetings. The skill's description names the requests it is meant for, including a recap, a follow-up email, action items and a CRM (customer relationship management) update.